Every time the event stream from Zoom drops, Hana, who maintains internal tools for a webinar production team, has to restart her listener by hand. She wants it to come back on its own.

For reliability, the `setup-zoom-websockets` skill in the partner-built Zoom plugin for Claude recommends automatic reconnection of Zoom WebSockets, the persistent connections that carry Zoom events to an app. Its sample function is:

```javascript
function connectWithReconnect() {
  const ws = connectWebSocket();
  
  ws.on('close', () => {
    console.log('Connection lost. Reconnecting in 5 seconds...');
    setTimeout(connectWithReconnect, 5000);
  });
  
  return ws;
}
```

`connectWebSocket()` is the skill's quick-start function that fetches an access token and opens the socket to Zoom. The wrapper listens for the `close` event, logs a message, and schedules itself to run again after 5000 milliseconds, which is 5 seconds. Since the scheduled function is `connectWithReconnect` itself, each new connection gets the same `close` handler.